**Old habit: I check stderr for Claude Code startup warnings. Is that still the right place?**

It is in non-interactive mode with text output, as long as you're outside a background session. There, Claude Code's startup warnings appear on stderr.

For interactive sessions, the habit fits versions before v2.1.305, where stderr was also a place to look, including for permission-rule warnings. Those permission-rule warnings now show as rows below the startup banner, such as `⚠ Deny rule Bsh matches no tool · check for typos`. In an interactive session today, look below the banner first and then in the debug log, which exists only in debug mode: start with `claude --debug-file <path>` and open that file.